If a Claude API task still runs long after the waits for first tokens and the generation time are accounted for, the remaining seconds were spent outside the model. Candidates include a request retried after a rate limit, a compaction, a tool that had to run, a queue, network transit or processing in the application's own code. Cutting any of these makes the task shorter. The task-time equation groups them in its last term, "everything else".